Collect the fragments, join them into the complete tool input, protect the JSON parse against failure, and return any unparseable input to Claude. Those steps describe how a Claude API client deals with tool input that was streamed unbuffered and unvalidated, which is what fine-grained tool streaming delivers. There are no new event types to learn, because its fragments come through the same Streaming messages events as standard tool use.